When model calls from your own Managed Agents server go to a cloud provider, the server can authenticate them with that cloud provider's credential. When they go to a model gateway that you choose, the token accepted by the gateway can do the job. A Claude API key is another possibility. Self-hosted Claude Managed Agents uses one term for whichever secret authenticates the server to its inference provider: the inference credential.